**Q:** I'm new to outcomes in Claude Managed Agents. My agent researches papers on `arxiv.org`, and I'd like the grader to open the links in its report and confirm them. Which domain list do I add `arxiv.org` to for the grader?

**A:** No list will do that. The outcome grader runs without the web tools, so it has neither `web_search` nor `web_fetch`. Enabling those tools in `agent_toolset_20260401`, or adding hosts to `allowed_domains`, changes what your agent can reach and gives the grader nothing. The same is true in multiagent sessions, whatever lists the coordinator and roster agents carry. Don't write grading criteria that depend on the grader searching the web or loading a URL.